**`policies` path of a Zoom Phone auto receptionist**

The `policies` path in the Zoom Phone API exposes an auto receptionist's policy: GET reads it and PATCH updates it. Adding a `policyType` segment addresses a policy subsetting, which POST adds, PATCH updates and DELETE deletes. In the Zoom plugin's Phone reference, these five operations sit under the Auto Receptionists tag.

```
GET    /phone/auto_receptionists/{autoReceptionistId}/policies
PATCH  /phone/auto_receptionists/{autoReceptionistId}/policies
POST   /phone/auto_receptionists/{autoReceptionistId}/policies/{policyType}
PATCH  /phone/auto_receptionists/{autoReceptionistId}/policies/{policyType}
DELETE /phone/auto_receptionists/{autoReceptionistId}/policies/{policyType}
```